**For a dashboard tile, I want "percent of controls someone has attested to." Can I divide non-null `attestation` entries by total controls in the Compliance API Security posture response?**

That figure can undercount, because a `null` `attestation` does not prove that nobody attested. The response leaves out these attestations:

- Every Failed (`control_failed`) attestation, on manual and automatic controls.
- Completed attestations on automatic controls, whether the check passes or fails.
- Any attestation on an information-only control.

An accepted risk on an automatic control is also `null` while the check passes on the accepted value. The Activity Feed also records attestations of the kinds that the response leaves out, so look there before reporting that a control was never attested.